**Q: Secondary endpoint results in the anthropics/healthcare FDA protocol template: any guidance on reporting format, assumption checks, populations?**

A: All three appear in Section 9.4.3 of the template, which is part of the clinical-trial-protocol skill. For presentation, describe how results will be shown; the examples are adjusted means (least-squares means, LSMEANS) with standard errors, odds ratios with 95% confidence intervals, prevalence rates and number-needed-to-treat. For assumptions, give details of the checks that certain analyses require, such as proportional hazards, transformations or, when appropriate, nonparametric tests. For populations, describe which ones the analysis will be conducted in, as discussed in Section 9.3, Populations for Analyses.